**What the commit and push review reads**

The commit and push review in Claude Code's security-guidance plugin is an agentic review that runs when Claude commits or pushes through its Bash tool. It reads surrounding code, including callers, sanitizers, and related files, to decide whether a finding is real before reporting it. The added context keeps false positives low on patterns that look dangerous in isolation but are safe in your codebase. The agentic review requires Python 3.10 or later and a successful Claude Agent SDK install; otherwise first-party authentication gets a single-shot review and third-party providers skip it.